Lena wants her file server to advertise one pattern covering a whole project folder, with a friendly label and an icon, rather than naming each file. She looks for a finished sample to adapt.

In the Model Context Protocol (MCP), version 2026-07-28, such a pattern is a resource template, delivered in the `ListResourceTemplatesResult` for a `resources/templates/list` request:

```json
{
  "resultType": "complete",
  "resourceTemplates": [
    {
      "uriTemplate": "file:///{path}",
      "name": "Project Files",
      "title": "📁 Project Files",
      "description": "Access files in the project directory",
      "mimeType": "application/octet-stream",
      "icons": [
        {
          "src": "https://example.com/folder-icon.png",
          "mimeType": "image/png",
          "sizes": ["48x48"]
        }
      ]
    }
  ],
  "nextCursor": "next-page-cursor",
  "ttlMs": 3600000,
  "cacheScope": "public"
}
```

The `uriTemplate` is used to construct resource URIs, and `title` is the human-readable label. The optional `nextCursor` signals that more results may be available. A `ttlMs` of 3600000 marks the list as fresh for one hour, and `"public"` lets any client or intermediary cache it across authorization contexts.